A backend developer whose team reaches Claude through Amazon Bedrock keeps two Claude Code sessions open on one laptop, one for the API and one for the client app. He wants one to pass a note to the other. Claude Code 2.1.248 made that possible for him by adding cross-session messaging, through the `SendMessage` and `ListAgents` tools, between sessions on the same machine on Bedrock, Vertex and Foundry. It also works when telemetry is disabled.

One detail matters when a subagent does the sending. If a subagent uses `SendMessage` to contact another session, any reply is delivered to the parent session's conversation and not to the subagent. Version 2.1.248 changed the tool's result to state this, so he looks for the answer in the parent conversation.